**Release checklist: shipping a token-trimming change to a live Claude API agent**

Progressive disclosure means sending a small prefix (the `system` prompt and `tools` at the front of each request) and letting the model fetch more when it needs it. Four checks apply before a change of this kind goes to production.

1. **Run the eval and read cost per completed task.** Content that leaves the prefix may come back as discovery turns, in which the model fetches what it used to read inline. On the workload in Anthropic's cookbook, putting the manual behind a tool cost the same as the configuration with explicit cache breakpoints, and accuracy went down.

2. **Decide what happens to open conversations.** Where the harness allows it, route only new conversations to the edited `system` or `tools`. A conversation already in flight restarts its prompt cache when the edit reaches it. On models that run the preserved-thinking check, the thinking blocks in its history also become invalid. If the rollout cannot be limited to new conversations, state both costs in the report. Tools declared from the start with `defer_loading` stay valid.

3. **Confirm that loop machinery is warranted.** Context editing, compaction, client-side pruning and subagents address deep loops in which bulky results pile up. A short loop never triggers them, so adding them there is pure overhead.

4. **Test any step moved to a subagent.** A subagent is a nested loop that takes in its own heavy tool results and returns one line, and it can run on a cheaper model. It begins with a fresh prefix and shares no cache with the parent. Leave the step in the main loop if the deciding model needs the intermediate context to judge well.